Entra error `AADSTS65001` at sign-in to the Microsoft 365 connector in Claude Desktop (Claude for Government) is what members see while tenant-wide approval of the app's Microsoft Graph permissions is still missing. On tenants that let members approve permissions themselves, the symptom is a per-member consent prompt instead. Both go away once an Entra administrator opens the app's **API permissions** page, selects **Grant admin consent for {your tenant name}**, and confirms, which covers every member at once.